**My agent changes its tools through mid-conversation system messages. How do those changes survive Claude API compaction?**

Have the compaction block record them. Compaction (beta, `compact-2026-09-04`) summarizes `role: "system"` entries in `messages` like any other compacted turn, but their tool changes can be carried forward:

1. Add the `inline-tools-2026-09-15` beta header to the compaction request. The block that comes back lists the changes in a `tool_changes` field.
2. Return that block unmodified, and the API applies the recorded changes on each request containing it.
3. Keep sending `inline-tools-2026-09-15` on every request that includes the block.

Watch for a missing `tool_changes` field. In that case the API accepts the block yet applies no tool changes, so you have to state them again.